Forecasting for marketing analytics in Claude is covered by three tools, whose names point to model accuracy, forecast channels and what-if runs. The what-if tool is `measurement_run_forecast_what_if`, the channel tool is `measurement_list_forecast_channels`, and the accuracy tool is `measurement_get_forecast_model_accuracy`. They are the forecasting tools of Funnel, a plugin in the claude.com marketplace.